A city orchestra is moving to a new Slack workspace, and its lone developer is writing the cutover runbook. He hopes that one command can unplug Claude from the old workspace, plug it into the new one and reset the company-wide defaults.

Those three steps can't be scripted with the Claude Tag API. That API, a beta for Claude Enterprise organizations, manages Claude Tag in Slack, but some tasks stay in claude.ai. Connecting or disconnecting a Slack workspace is one of them, and the same holds for an Enterprise Grid. Changing the organization's Slack defaults is another, done on the **Slack** page in Claude Tag settings.

His runbook should list these as manual claude.ai steps for a person to perform, and keep the scripted part for the endpoints that the API does offer.